**Running the formatter after every edit**

Amara leads a frontend team. She keeps asking Claude Code to run the code formatter after changing a file, and she wants that step to stop depending on the model choosing to do it.

A hook is the right tool. In Claude Code, a hook is a handler you define that executes automatically at a specific point in the lifecycle, such as before a tool runs, after a file edit, or at session start. Hooks are deterministic: they fire at fixed lifecycle points, and the model's discretion plays no part in whether they fire.

The handler can be a shell command, an HTTP endpoint, an MCP tool, an LLM prompt, or a subagent. For Amara's goal, the lifecycle point is after a file edit, and the handler is the shell command that runs her formatter.